**Clock drift on the workload host**

Clock drift on the workload host can cause Anthropic to reject a Workload Identity Federation JWT that is valid in every other respect. Claude Platform checks the token's time claims during the exchange: `exp` must be in the future, and `nbf` and `iat` must be in the past. The skew window for these checks is 30 seconds, so verify the host's clock when the other claims look correct.